**When a demand letter is marked "without prejudice"**

A letter that is a settlement communication calls for a marking of "without prejudice" or "without prejudice save as to costs," whereas a letter that asserts a claim often goes without one. Because the answer also depends on jurisdiction, uncertainty should be resolved by asking. That is the position taken by Anthropic's `demand-draft` skill, which lists marking among the matter-level posture items Claude confirms with the user. The skill ships in the litigation-legal plugin within the claude-for-legal repository.